Trend charts on the morning-plant-pulse dashboard, from Anthropic's Claude for Manufacturing plugin, are inline SVG built in code with their numbers baked in. They use three house style tokens: `--accent` for the measured series, `--line` for gridlines and `--warn` for the marker of a partial day. Under each chart sits a table of the same values, included because a table can be checked against the figures block and a chart cannot.